# Worked example: moving a Claude Code session with `/cd`

Priya starts Claude Code v2.1.246 or later in `~/work/api` with `--add-dir ~/notes`. Halfway through, the task shifts to a project she has never opened in Claude Code, so she runs:

```
/cd ~/work/web
```

**The trust prompt.** Because `~/work/web` isn't trusted yet, Claude Code asks her to trust the workspace. The prompt lists the allow rules, additional directories, hooks, and helper commands that the folder's settings would activate, so she can review them first. Declining would leave the session in `~/work/api`. She accepts.

**What carries over.** The conversation continues. `~/notes` stays available, since directories added for the session with `--add-dir` or `/add-dir` are kept. Environment variables from the `api` settings remain in effect, with the `env` values from `web` applied on top.

**What loads right away.** Claude Code loads the `CLAUDE.md` of `web` and applies its project settings, including permission rules and hooks. It also applies the project's skills and subagents, the plugins its settings enable (apart from ones that need an install), the local-scope MCP servers registered there, and its `.mcp.json` servers, which go through the same server approval as at startup.

**What goes away.** The project and local-scope MCP servers of `api` disconnect, as do the servers of plugins that are no longer enabled. The additional directories of `api` are replaced by those of `web`.

The primary working directory is now `~/work/web`. When Priya runs `--resume` from that folder later, Claude Code finds the moved session.